**Incident review: a status board that showed Claude as off**

*Summary.* An internal status board reported Claude as off in a group of Slack channels where people were using it. The board read from the Claude Tag API, the beta API (header `experimental-claude-tag-2026-10-21`, Claude Enterprise organizations only) that manages Claude Tag settings for Slack channels and workspaces.

*What the job did.* With the Enterprise Admin API key in `ANTHROPIC_API_KEY`, a Python job ran this call for each channel's `slch_` ID:

```python
client = anthropic.Anthropic()

channel = client.beta.organization.claude_tag.slack_channels.retrieve(
    "slch_011CZkZmRt4vNq8sHbYw2KdX"
)

print(channel.settings.enabled)
```

The board displayed "off" whenever `enabled` was not true.

*Cause.* The call is Get Slack Channel without `include_inherited`, and in that form the endpoint returns stored values. A setting that a channel inherits instead of storing comes back as `null` in the JSON. The affected channels inherited the setting, and the board treated `null` as off.

*Fix.* The board now takes its on/off column from what applies in each channel. The stored-value call remains for a second column, where `null` is no longer rendered as off.

*Related cleanup.* The review also wrote down what a channel object contains: its IDs, its settings and their sources, and when it was set up and last changed. In the JSON, `type` is `slack_channel`, and `slack` holds Slack's own `workspace_id` and `channel_id`. The board uses those two values to match each row to its Slack channel. Workspace objects have the same fields, but their `type` is `slack_workspace` and their `slack` field holds only `workspace_id`, so the job checks `type` before it looks for a channel ID.